Code review on a court-schedule lookup agent turned up a pile of `any` annotations. The TypeScript developer didn't know what shape each browser action's arguments would have, so her editor offered no help.

The browser toolset class in the Python and TypeScript SDKs (beta) already types these arguments. Every member of a driver, meaning each browser action in a subclass of `BetaAbstractBrowserToolset20260801`, is handed two things: the call context and the member's input as a typed object. For `navigate`, that object is a `BetaBrowserNavigateInput`.

In TypeScript the input types live in `@anthropic-ai/sdk/resources/beta`:

```typescript
import type { BetaBrowserNavigateInput } from "@anthropic-ai/sdk/resources/beta";
```

Her colleague maintaining a Python build gets the same type from `anthropic.types.beta`:

```python
from anthropic.types.beta import BetaBrowserNavigateInput
```